# Briefing: The scvi-tools Quick-Diagnosis Table

**What it is.** Anthropic's bio-research plugin, kept in the anthropics/knowledge-work-plugins repository on GitHub, includes an scvi-tools skill. One of that skill's reference files, `references/troubleshooting.md`, gathers the diagnosis and repair of common problems for every scvi-tools model in one place. It opens with a table that pairs each symptom with a likely cause and a quick fix. The causes are labelled as likely, so each row is a first thing to check.

**Input and installation symptoms.** The message "X should contain integers" points to normalized data sitting in `X`. scvi-tools needs raw integer counts, and the same requirement lies behind the "layer not found" error. The quick fix names a counts layer during setup:

```python
scvi.model.SCVI.setup_anndata(adata, layer="counts")
```

An import error usually means dependencies are missing, and the table's fix is a full install:

```bash
pip install scvi-tools[all]
```

**Training symptom.** A training loss that turns to NaN is attributed to bad data or the learning rate. The first check is for cells or genes whose values are all zero.

**Integration symptoms.** Two rows describe opposite failures when data from several batches are combined. If batches do not mix, the likely reason is too few shared features, so the table advises using more highly variable genes (HVGs) and checking how much the gene sets overlap. If the result is over-corrected, integration has been too aggressive, and the suggested response is to use the scANVI model with labels.